A new kind of persistent UI state in the email-agent demo's design needs an identifier, a display name, a description and starting data for when the state is created. One TypeScript file supplies all four, after declaring a state interface such as `FinancialDashboardState`:

```typescript
export const config: UIStateTemplate<FinancialDashboardState> = {
  id: "financial_dashboard",
  name: "Financial Dashboard",
  description: "Tracks income, expenses, and financial metrics",
  initialState: { expenses: [], income: [], categories: {}, monthlyTotals: {} }
};
```

The UI State and Components Specification in anthropics/claude-agent-sdk-demos types this exported `config` with the generic `UIStateTemplate`, which the file imports from `'../types'`.